**Entry forms in `subagents.predefined_agents`**

`subagents.predefined_agents` is the roster, meaning the list of agents a coordinator can delegate to, inside a `multiagent_20261001` block of Claude Managed Agents (beta). Two forms of entry can sit in the same list. An agent ID string such as `worker.id` refers to a separately created agent, which runs on its own `model`, `system` and `tools`. The object `{"type": "self"}` stands for copies of the coordinator. In this Python fragment, `worker` is the result of an earlier `client.beta.agents.create` call.

```python
subagents = {"type": "enabled",
             "predefined_agents": [worker.id, {"type": "self"}],
             "inline_agents": {"type": "disabled"}}
```